A purchasing assistant at a furniture maker finds that one timber supplier's paperwork has gaps. He wants the supplier to fill them in directly, and he is about to forward the request to a shared inbox that several people read.

In EUDR compliance, the Claude marketplace plugin that finds missing Article 9 information per supplier under the EU Deforestation Regulation, a supplier request creates a link. The listing says that link "lets its holder submit data." The ability to submit goes with possession of the link, so anyone who receives it can use it. The listing counts this among the tools that do more than read. The assistant would do better to send the link to the specific contact who should be supplying the missing information than to a shared inbox.